**When the capture hook writes no reply file**

The Stop hook that captures replies on a Claude Code self-hosted test runner exits without writing anything in either of two situations: its output variable is missing from the runner's environment, or the directory it names isn't there.

```sh
[ -n "${E2E_REPLY_DIR:-}" ] && [ -d "$E2E_REPLY_DIR" ] || exit 0
```

That variable is `E2E_REPLY_DIR`. Set it at the point where the runner launches, be it a CI step, pod spec or systemd unit, and provide it to the test script too. Team and Enterprise plans get self-hosted environments in public beta.